The request header named `anthropic-workspace-id` matters for one kind of credential in the Anthropic Rust SDK (beta): a personal or service account API key that is scoped to the organization. With such a key, put the workspace ID in this header when calling the Claude API. The Rust SDK also provides a per-request option for selecting the workspace.